# Worked example: splitting a release workflow across Claude Code extensions

A developer has four wishes for Claude Code and needs to match each one to an extension type.

**Wish 1: "I paste our changelog rules into chat every week."**
Repeated instructions point to a skill. The developer moves the rules into a `SKILL.md` file, written in Markdown, which Claude reads. A skill changes what Claude knows and does.

**Wish 2: "Claude should look up tickets in our tracker."**
The tracker is an external system, so this calls for an MCP server. That is an external process or service that gives Claude tools, and it can be written in any language.

**Wish 3: "My existing script should log every tool call."**
With a script already written and a goal of blocking, allowing, or logging an event, a settings hook is a better pick than a mod. A settings hook is a shell command, HTTP request, or prompt that Claude Code runs on a lifecycle event, set up as a script and a `settings.json` entry. If needs grow, it can also decide whether a tool call or prompt proceeds, change a tool call's arguments and result, and add context for Claude.

**Wish 4: "I want a pane showing release status."**
A pane requires a mod, a plugin with JavaScript or TypeScript hooks. The developer describes the pane in a Claude Code session and has Claude write the mod. The built-in mod `cc-plugin-plugin-authoring` gives Claude the `plugin-authoring` skill for writing mods. It is on unless Anthropic has turned installed mods off remotely, and it can be disabled in `/plugin`.

**Packaging.** One plugin can hold mods, settings hooks, skills, and MCP servers together, so the four pieces can ship to teammates as a single plugin.